**If I worked at ABC Legal and had never written software, what would I actually do to get an agent running?**

You would clone the repository, copy one of the starter templates in ABC Legal's Claude Managed Agents starter kit, and tell Claude Code what the agent should do. You get back everything the agent needs: its config, prompt, credential store and memory. No software writing is required of the builder. Each agent sits in its own folder with a standard layout, consisting of a JSON config file, a system prompt in Markdown, deployment scripts and operational documentation. Deployment is automatic, since merging a change into the main branch deploys the agent.